**Max number of agents a lead can list in Managed Agents?**

Twenty unique agents per list. In the `multiagent` block of a Claude Managed Agents (beta) agent, `subagents.predefined_agents` holds the saved agents it can delegate to directly, and it takes up to 20. The list `workflows.predefined_agents` holds the saved agents available to dynamic workflows, which are programs the agent writes to run many agents in the background, and it has its own allowance of 20. The two lists aren't counted together.

The cap counts distinct listed agents, not running instances. A lead can call several copies of the same subagent, as long as it stays within the session's thread limit. A thread is the isolated event stream in which each agent runs.